Nadia runs bookkeeping for a dozen small restaurants and has built an Agent Skill that reconciles supplier invoices. For a week she tested five rewrites of the text that tells the agent when to use it, and version three scored best on the queries she had set aside. Yet her agent still behaves as before, because the winning text lives only in her notes.

In Agent Skills, agents load each skill's `name` and `description` at startup and use them to decide whether to read the full `SKILL.md`. So the first step after selecting the best description is to update the `description` field in the frontmatter of `SKILL.md`. Nadia opens the file, replaces the old value with version three, and saves it. She then checks the length and confirms that the skill triggers.